`stop_reason` records why Claude stopped generating, and the Claude Messages API sets it on each response to a request that succeeded. It isn't an error code. An error means the API failed to process the request, whereas a stop reason describes how generation ended on a request that went through. Code that reads the field can choose among four next steps: accept the response unchanged, continue the conversation, retry, or switch to another model as a fallback.